**The Call Queues tag: core operations**

Call Queues is a Zoom Phone API tag with 17 operations in total. Five of them cover the queue itself, as listed in the Phone reference of the partner-built Zoom plugin in Anthropic's knowledge-work-plugins repository. On the collection path, GET lists call queues and POST creates one. On the path with `callQueueId`, GET returns a queue's details, PATCH updates those details and DELETE deletes the queue.

```
GET    /phone/call_queues                 listCallQueues
POST   /phone/call_queues                 createCallQueue
GET    /phone/call_queues/{callQueueId}   getACallQueue
PATCH  /phone/call_queues/{callQueueId}   updateCallQueue
DELETE /phone/call_queues/{callQueueId}   deleteACallQueue
```